**I run overnight jobs through Claude's Message Batches API in a workspace with our own encryption key. If the key service goes down mid-batch, do I need to write retry logic?**

The Message Batches API does those retries for you. When requests fail because Anthropic can't reach your customer-managed encryption key (CMEK), for instance during an outage of your key management service (KMS), it retries them until your key is available or the batch expires.

Batch expiry is the limit: if the outage outlasts the batch, the retries stop. Direct Messages API calls work differently. They return a 503 error with the code `cmek_key_unreachable`, and retrying them is up to you.